A message thread in the Claude Messages API is append-only, so its earlier turns cannot be swapped for a summary. This shapes how threshold compaction (beta `compact-2026-01-12`, summarization at a token trigger) works there. The API also does not store the response containing the `compaction` block that holds the summary, which rules out appending it and continuing the same thread. The conversation carries on in a new thread started from the summary.